**Is "nothing found" an error for an MCP tool?**

*I'm following the Python MCP weather server tutorial. I figured that when a state has zero weather alerts, `get_alerts` throws an error. Right?*

No, a state with no alerts gets a normal result. The tutorial, written for the Python MCP SDK 2.4.0 or higher, treats that case as an empty list. `get_alerts` returns a regular `CallToolResult` whose structured data has an empty `alerts` list and whose text reads `No active alerts for {state_code}.`, with the state filled in:

```python
if alerts.alerts:
    text = "\n---\n".join(format_alert(alert) for alert in alerts.alerts)
else:
    text = f"No active alerts for {state_code}."
return CallToolResult(
    content=[TextContent(type="text", text=text)],
    structured_content=alerts.model_dump(mode="json"),
)
```

The tool raises `ToolError` only when the National Weather Service request yields no data or the data lacks a `"features"` key.